For getting competitive intelligence, win-loss data and deal support inside Claude, the Claude marketplace lists a connector that promises answers which arrive instantly and come with citations. The marketplace page describes the material behind those answers as "trusted competitive intelligence and win-loss data." The connector is called Klue, and the page offers an "Add to Claude" link for it.